**Scopes for managing permissions on a Zoom video channel**

An app that manages channel permissions in Zoom Video Management works with scopes named after `permissions` rather than `channel`. Viewing them through List channel permissions uses `video_mgmt:read:list_permissions`. Creating them uses `video_mgmt:write:permissions`, changing them uses `video_mgmt:update:permissions`, and removing them uses `video_mgmt:delete:permissions`. Every one of the four has an `:admin` counterpart. Together they form the Permissions table of the granular OAuth scopes reference that ships with the Zoom plugin's oauth skill in anthropics/knowledge-work-plugins.